**Do I write the send-execute-resend loop myself in Go?**

*I assumed the Claude Go SDK leaves the tool-calling loop to me, so I was about to code it by hand.*

The Go SDK has a tool runner, in beta, that executes tools and handles the request/response cycle. Create it with `client.Beta.Messages.NewToolRunner`, passing a `[]anthropic.BetaTool` first and `anthropic.BetaToolRunnerParams` second. The request settings are nested in that struct's `BetaMessageNewParams` field. Ranging over `runner.All(ctx)` then gives you a message and an error at every step.

```go
runner := client.Beta.Messages.NewToolRunner(
	[]anthropic.BetaTool{calculateSum},
	anthropic.BetaToolRunnerParams{
		BetaMessageNewParams: anthropic.BetaMessageNewParams{
			Model:     anthropic.ModelClaudeOpus5_6,
			MaxTokens: 1024,
			Messages: []anthropic.BetaMessageParam{
				anthropic.NewBetaUserMessage(anthropic.NewBetaTextBlock("What's 15 + 27?")),
			},
		},
	},
)

for message, err := range runner.All(ctx) {
	if err != nil {
		log.Fatal(err)
	}
	fmt.Println(message)
}
```

A manual loop remains the right choice for human-in-the-loop approval, custom logging or conditional execution.